**Q: What are the ways to get Claude into a Slack channel? Only the invite command?**

The invite command is one of four routes a member can use with the Claude Slack app:

* Run this in the channel:

```
/invite @Claude
```

* Select **Add to channel** on a channel that Claude suggests in a direct message.
* Select **Approve and post** on a message Claude drafted in a direct message for a public channel it doesn't belong to. On approval, Claude posts the message and also joins that channel.
* Pick a channel in a weekly suggestion message, the direct message Claude sends about once a week to the person who connected the workspace.